**Claude apps gateway and `capability_rejected:` tokens**

Claude apps gateway, Anthropic's self-hosted gateway, substitutes stable `capability_rejected:` tokens for the error wording of cloud providers. One such token is:

```text
capability_rejected: prompt_too_long
```

Most of Claude Code's automatic retry logic matches on the upstream provider's error wording, so a rewritten error normally breaks recovery. A message that carries one of these tokens is the exception, and Claude Code still recognizes the error that Claude apps gateway returns.